An empty input, or a number where the package name belongs, stops a `run_tests` call before it starts in Anthropic's Python example for async tools on the Claude Messages API. Nothing is handed to the executor and no running call is recorded. Claude gets a `tool_result` with `"status": "failed"` and the text `"Missing input: package"`. The deciding test is the following pair of lines, which open the function `start_tests`:

```python
package = tool_input.get("package")
if not isinstance(package, str):
```